**A silent gap left by a wildcard-only host list**

The session opens without an error, yet a web tool never returns anything from `example.com`. In a `limited` Claude Managed Agents (beta) environment, this happens when the tool's `allowed_domains` names `example.com` and the environment holds only `*.example.com`. The check at creation accepts that pairing, although the wildcard does not match the bare domain. An agent needing only particular hosts should have them listed exactly; one needing the whole site requires `example.com` next to `*.example.com` in `allowed_hosts`.